**Compaction block acceptance versus kept thinking validity**

A compaction block from the Claude API (beta, `compact-2026-09-04`) is still accepted on later requests when a preserved-thinking condition has been broken. The part that fails is the kept thinking, meaning thinking blocks in turns after the block, on the first later request that sends it. A later request may also use another `system`, other `tools`, or another model that supports on-demand compaction. The API accepts the block in those cases too, though the change can invalidate the kept thinking on models such as `claude-sonnet-5-5`.